`Anthropic\Bedrock\MantleClient` is the PHP SDK's client for Claude in Amazon Bedrock, which serves the Messages API on the `bedrock-mantle` endpoint. The constructor accepts the AWS region as the named argument `awsRegion`. Messages go out through `$client->messages->create()`, with `model`, `maxTokens` and `messages` as named arguments. The ID `anthropic.claude-opus-5-5` selects Claude Opus 5.5.

```php
use Anthropic\Bedrock\MantleClient;

$client = new MantleClient(awsRegion: 'us-east-1');

$message = $client->messages->create(
    model: 'anthropic.claude-opus-5-5',
    maxTokens: 1024,
    messages: [
        ['role' => 'user', 'content' => 'Hello, Claude'],
    ],
);
```